**Q: What earns an APPROVE from the anthropics/healthcare prior-auth skill in default mode?**

One condition does: all required criteria must be rated MET. In the decision table for Lenient Mode, the default policy in the Prior Authorization Review Skill's `references/rubric.md`, that is the only row whose action is APPROVE. The reason the table gives is "Clinical evidence supports medical necessity". The other rows lead to PENDING, meaning the request is held rather than approved or denied, except that a missing coverage policy allows PENDING or continue. The rubric also checks provider verification and code validity before it evaluates the medical necessity criteria. An APPROVE is a draft recommendation that requires professional review and confirmation.